With several Claude Code sessions running in the background at once, for instance on separate pieces of work, you may want one place to see them rather than tracking each one separately. Claude Code offers a single screen for background sessions: open your shell and run `claude agents`. Keep in mind that this feature currently has research preview status.